A property-management app wants a green, amber, or red badge beside each landlord account, showing whether Anthropic is limiting that landlord's use of the Claude-powered tenant messaging feature. Each landlord has a Claude Platform user profile, the record for one end customer.

The `enforcement_status` field fits a badge because it summarizes the profile's open enforcement actions (restrictions or bans from Anthropic) in one value:

* `unrestricted`: the profile shows no open action.
* `restricted`: one or more actions are open, and none is a ban.
* `banned`: a ban is open.

The companion field `enforcement_actions` lists the open actions themselves, which suits a detail view. Both fields appear on each user profile in a create, retrieve, update, or list response, so the app can refresh its badge from any of those four responses.